Saving after every field is a habit for the administrator of a manufacturer's internal parts-catalog chatbot. Her organization has access to the safeguards program, her bucket is connected, and she now wants to switch the protection on for the chatbot's workspace.

Enterprise Frontier Safeguards (EFS), in beta on Claude Platform on AWS, is turned on per workspace, and the settings should be saved once, at the end. For an organization without a Legacy Zero Data Retention arrangement, the steps are:

1. Open the Data retention page in the Claude Console.
2. At the top, switch from **Organization** to the workspace created for EFS.
3. Select the **Enterprise Frontier Safeguards** card.
4. Select the bucket under both **Sealed Safety Data storage** and **Safety Case and Transcript storage**.
5. Optionally pick a key under **Encryption key**.
6. Save.

She stays on the page throughout. If the card is marked **Ineligible**, the badge's tooltip gives the reason and what to do.